A cluster upgrade is typically the only time Kubernetes rotates its service account signing key, so the event is rare. For pods reaching the Claude API through Workload Identity Federation (WIF), it can still stop token exchanges, which return a signature error until the federation issuer receives the cluster's new key set (JWKS). The job of pushing that update falls to you whenever the issuer was registered with `inline` keys.